**Equipping a shell agent with search and strategic guidance (Python)**

Shell access, web lookups and a second opinion from `claude-opus-5-6` fit in three dictionaries. The custom shell tool is described by a name, a description and an `input_schema`. The search entry is identified by the type `web_search_20250305`. The second opinion comes from `advisor_20260301`, the advisor tool in beta on the Claude Messages API, which lets the faster executor model ask a stronger model for a plan.

```python
tools = [
    {"type": "web_search_20250305", "name": "web_search", "max_uses": 5},
    {"type": "advisor_20260301", "name": "advisor", "model": "claude-opus-5-6"},
    {
        "name": "run_bash",
        "description": "Run a bash command",
        "input_schema": {
            "type": "object",
            "properties": {"command": {"type": "string"}},
        },
    },
]
```